Kwame has just become head of commercial contracts at a growing software company. How his team works, and which positions it takes, is spread across old emails and the memories of three colleagues. He wants Claude to understand the practice but has no idea where to start writing it all down.

The Commercial Legal plugin for Claude Cowork includes a skill for this first step, `/cold-start-interview`. Running it starts an interview in which Claude learns the team's commercial contracts practice, and the skill then writes the team practice profile. Kwame adds the plugin, runs `/cold-start-interview` and answers the questions instead of drafting a description from a blank page. The same plugin also ships `/review`, which checks agreements against a playbook, and `/stakeholder-summary`, which turns a review into a summary for business readers.